**New to mods here. My `prompt.submit` hook drops normal prompts fine, but one of our skills runs from its slash command with no check at all. What am I missing?**

Check whether that skill is declared with `context: fork`. In Claude Code, a mod's `prompt.submit` hook doesn't run for the `/command` of a skill with `context: fork`, so it never gets the chance to return a drop for it. To stop that command, handle the `command.run` event and return `{ text: 'the reason' }` without calling `next`. Note that the key is `text` here, while `prompt.submit` uses `drop`.

```javascript
on('command.run', async () => {
  return { text: 'Commands are paused in this project' }
})
```

As written, this example refuses every command it handles, so add your own condition and return `next(e)` for the commands you allow.